A slash-command handler at a podcast network already knows which Slack channel it runs in. Its author hoped to reuse that channel identifier to look up the record that links a Claude setup to the channel.

That record is a Bundle target in the Claude Tag API (beta, Claude Enterprise organizations only): one Bundle attached to one Slack channel or workspace. Its ID is opaque and is never the channel's or workspace's own ID, so the handler has to use the target ID that the API supplies.

A second value is needed too. A target doesn't hold its Bundle's ID, and requests for the target need both IDs. The handler's lookup table should map each channel to a pair, such as target `btgt_011CZkZpBv9yQd6wKhAr8MnU1CZkZwPd5fSj8tMxUr3ZcH` with Bundle `capp_011CZkZjLP1cWxj5EtMmdgbq`.